Suppose a Python script should reach a Claude Opus 5.6 deployment on Microsoft Foundry using Microsoft Entra ID tokens and no API key. With Entra ID authentication enabled on the resource, the script creates a token provider with `azure.identity` and hands it to the `AnthropicFoundry` client through the `azure_ad_token_provider` argument.

```python
from anthropic import AnthropicFoundry
from azure.identity import DefaultAzureCredential, get_bearer_token_provider

token_provider = get_bearer_token_provider(
    DefaultAzureCredential(), "https://ai.azure.com/.default"
)
client = AnthropicFoundry(
    resource="example-resource",  # your resource name
    azure_ad_token_provider=token_provider,
)

reply = client.messages.create(
    model="claude-opus-5-6",  # or your custom deployment name
    max_tokens=1024,
    messages=[{"role": "user", "content": "Name three uses for a token provider."}],
)
print(reply.content)
```

Two values are yours to set: `resource` holds the name of your Foundry resource, and `model` holds your deployment's custom name if you gave it one.